**Q: I'm tired of retyping our materiality cutoff and the CFO's wording preferences each month. Can Claude Cowork hold on to those?**

Create a Claude Cowork project from your board-prep folder. The project keeps the materiality threshold, the slide template and the CFO's preferred phrasing attached. Put recurring values such as materiality in the project instructions. After that, a prompt can simply ask for "top movers above our materiality threshold," and the phrase "above our threshold" means your team's own number every month, with no need to restate the figure in each request.